**Q: My SSH host connects fine when I type `ssh` in a terminal, but Claude Desktop either fails or acts differently. Where do I even start?**

Compare your configuration against five setups that can work in a terminal yet fail or behave differently in Claude Desktop SSH sessions:

* `ProxyJump`, SSH certificates, or Kerberos, on Windows
* A `ProxyCommand` that needs shell variables or AWS credentials, on macOS or Linux
* A `RemoteCommand` that enters a container
* Port forwarding
* A macOS remote machine that connects to other devices on its local network

If one of them matches your situation, troubleshoot that setup first. When none of the five applies to you, get Claude Desktop's logs and use them to troubleshoot the connection.